The variant directory (`baseline`, or `v<N>` for a later version of the app) is where an eval runner built with the claude-api skill saves files that the model produces. After writing a file such as `baseline/out/case_3.html`, the runner adds an attachment to the trace turn that produced it, with a `ref` relative to the flow root, the directory that contains the variant directories.

```json
{"role":"assistant","content":"...","attachments":[{"kind":"html","ref":"baseline/out/case_3.html"}]}
```